An IT consultant, Henrik, is setting up a Zoom chat bot for a veterinary clinic. Because the bot will run unattended on a server, he is about to pick the app type whose name mentions servers.

That choice would block him. The `build-zoom-team-chat-app` skill in the Zoom plugin for Claude warns: "Do NOT use Server-to-Server OAuth". Its reason is that Server-to-Server (S2S) apps don't have the Chatbot/Team Chat feature, and only General App (OAuth) supports chatbots.

The skill gives three steps for creating a Zoom app for Team Chat:

1. Go to the Zoom App Marketplace at `https://marketplace.zoom.us/`.
2. Click Develop → Build App.
3. Select General App (OAuth).

Henrik should select General App (OAuth) at the third step. His bot then uses the Chatbot API, which authenticates with the `client_credentials` grant and sends messages under the bot's identity.